FGBLc1 identifies the Euro Bund future, TYc1 the US 10Y Note future and FFIc1 the UK Gilt future. These three RICs (instrument codes) are the examples given for the one input that a bond futures basis analysis in the LSEG Financial Analytics Plugin requires. A market data date can be supplied as well, and when it is left out, today's date applies. Both inputs are gathered by the `/analyze-bond-basis` command.

```
/analyze-bond-basis FGBLc1
```